Before a quarterly planning meeting, design manager Kwame needs to show leadership how healthy the component library is and what to fix first. A vague list of complaints won't get time allocated.

Running `/design-system audit` from the design-system skill in Anthropic's Design plugin gives him a report with a set template. It opens with a summary line:

```markdown
**Components reviewed:** [X] | **Issues found:** [X] | **Score:** [X/100]
```

A naming consistency table follows, listing each issue, the components affected and a recommended standard to adopt. Next come a token coverage table, which counts hardcoded values against the defined design tokens, and a component completeness table. The report closes with three priority actions, starting with the most impactful improvement. Kwame can bring the score out of 100 and those three actions to the meeting.